Two developers at a laundry-pickup startup disagree about connecting their order-update writer on ECS to Claude. One wants to click through a web page, and the other wants a repeatable script. They wonder whether the choice changes what they must prepare.

The values are the same either way. With Workload Identity Federation, an AWS workload exchanges an AWS-signed OIDC token for Claude API access, and the Anthropic side consists of three resources:

- a **federation issuer**, which registers the AWS account's STS issuer URL;
- a **service account**, the Anthropic identity that the IAM role maps to;
- a **federation rule**, which matches tokens from the issuer and targets the service account.

These values can be entered in the Claude Console wizard or sent to the Admin API. The person doing the setup needs permission to create service accounts, federation issuers, and federation rules in the Claude Console for the Anthropic organization.